**Comparing this month's eval scores with last month's**

A team tracking a Claude API application may want to set new eval scores beside older ones. If the grader, the scoring function, was changed in between, the two sets of numbers cannot be compared. Keeping the test cases and grader under a shared version shows which scores belong together. Add pinned dependencies and a specified environment, and the eval meets the requirement of being reproducible over time.